# Editor's corrections to a draft Claude Platform wiki page, dated April 15, 2026

A colleague drafted an internal summary, and six sentences needed fixing.

**Draft: "Both old Haiku models are gone everywhere."** On February 19, 2026, Claude Haiku 3.5 (`claude-3-5-haiku-20241022`) was retired and returned errors on the Claude API, but it remained available on Amazon Bedrock and Google Cloud. Claude Haiku 3 (`claude-3-haiku-20240307`) was only deprecated that day, with retirement scheduled for April 20, 2026. Claude Haiku 4.5 was recommended for both.

**Draft: "Automatic caching replaces block-level cache control on all clouds."** The February 19, 2026 launch covered the Claude API and Microsoft Foundry, and the feature worked alongside block-level cache control for fine-grained optimization.

**Draft: "The Bedrock Messages endpoint needs a new request format."** The April 7, 2026 research preview at `/anthropic/v1/messages` (`bedrock-mantle`) took the same request shape as the first-party Claude API. It ran in `us-east-1` on AWS-managed infrastructure with zero operator access, and an Anthropic account executive handled access requests.

**Draft: "Anyone can try Claude Mythos Preview."** Access was by invitation only. The April 7, 2026 announcement described a gated research preview for defensive cybersecurity work within Project Glasswing.

**Draft: "Only session calls need the Managed Agents header."** At the April 8, 2026 beta launch, all Claude Managed Agents endpoints required `managed-agents-2026-04-01`, whether creating agents, configuring containers or running sessions.

**Draft: "Claude Opus 4 was switched off yesterday."** April 14, 2026 brought the deprecation announcement for `claude-opus-4-20250514`. Retirement on the Claude API was scheduled for June 15, 2026, and the recommended migration target was Claude Opus 4.8.